**No `classifier_request_started` line after the `curl` test**

Having Claude run `curl https://example.com` in a Claude Code auto mode session logged with `--debug-file` is meant to show which model the classifier used. If `classifier_request_started` never appears, either the server is set to review the session's calls, or the model in `CLAUDE_CODE_AUTO_MODE_MODEL` hasn't been tested. In the second case, confirm that the session is in auto mode, confirm that `curl` matches no permission rule, turn the sandbox off and repeat. To tell the cases apart, run `/status`: `Auto mode server` reads `Enabled` for the first and `Disabled` for the second.